Professor Okafor is writing orientation notes for new students in her family law clinic, and one question keeps coming up: at what point does a case's record of client contact begin? Some students assume it starts with the first follow-up call.

It starts earlier. In the legal-clinic plugin from Anthropic's claude-for-legal GitHub repository, the `/client-comms-log` skill keeps a per-case communications log, and the first entry in every new case's log is the intake contact from `/client-intake`. When no log exists yet, the skill creates one with this header:

```markdown
# Communications Log — [case name]

**Case ID:** [case-id]
**Client:** [name]
**Opened:** [YYYY-MM-DD]

Append-only. Most recent at top.

---
```

New entries are prepended above older ones, so the intake contact remains the oldest entry. A student who inherits the case can read the contact history from the intake onward.